**Q: We have several organizations under one parent. I'm assuming a single admin key sees all their Safety Cases and can't touch anything else. Correct?**

That's wrong in both directions. On Claude Platform, a Console Admin API key with access to the beta Safety Cases API reaches only the Safety Cases of its own organization. Sitting under a parent organization doesn't extend it to the other organizations.

The key also isn't limited to Safety Cases. It does everything else that a Console Admin API key does, such as managing workspaces. Whoever holds it for case review holds those admin abilities too, which is one more reason to limit who can create and hold these keys.